**`cleanupPeriodDays` and `SessionStore` transcripts**

`cleanupPeriodDays` is the CLI setting that sweeps local-disk transcripts under `CLAUDE_CONFIG_DIR`. When an application built on the Claude Agent SDK for Python mirrors transcripts to a `SessionStore` (a storage backend such as the reference Redis adapter, `RedisSessionStore`), this local sweep runs independently of the store. Retention in the store is a separate job: the Redis adapter never expires keys by itself, so it needs Redis key expiration or a scheduled sweep on its prefix.